The spec for an internal "credentials" screen at a music-licensing marketplace lists six buttons, sketched before anyone checked what Claude Platform permits. The developer assigned to it needs to know which ones can be wired to real requests.

The screen's backend would call the Admin API, Anthropic's interface for managing an organization's members, workspaces, invites, and API keys programmatically. For API keys that already exist, it offers three operations and no others:

- read a key
- rename a key
- change a key's status

A detail view, an editable name field, and a status control are all buildable. A "new key" button is not, since keys are created in the Claude Console. The read side suits a periodic audit, where Anthropic recommends checking each key's `expires_at` value and giving keys meaningful names.